`[gatewayDiscovery]` marks the debug log lines that show whether Claude Code's gateway model discovery ran. Discovery is the startup query for the model list of an organization's LLM gateway proxy, enabled by `CLAUDE_CODE_ENABLE_GATEWAY_MODEL_DISCOVERY=1`. Start a debug session:

```bash
claude --debug
```

Then look in `~/.claude/debug/<session-id>.txt`. Claude Code logs how many models it cached the first time discovery succeeds and logs again only when the gateway's list changes. A `404`, a timeout, or a redirect is recorded there too.